"Notional USD" is a chart label in Anthropic's Claude Platform guide to optimizing for cost and intelligence. It marks a chart whose dollar amounts are computed rather than billed: the token counts of each request are priced at the rates the guide states, such as $2 USD and $10 USD per million input and output tokens for Claude Sonnet 5. Such a chart does not report invoice amounts.